An owner may want a recurring report to draw on a tool that has not been connected or does not appear among the listed connectors. In that case Claude's instruction is to offer `build-connector`, since the named connectors mark what has been tested and do not set a limit. This guidance is given in report-pack, the skill in Anthropic's Small Business plugin that delivers recurring report packs.